**Q: Isn't Terra Powered by Manifold something the Broad Institute built with Anthropic as a brand-new product?**

Not quite. The Broad Institute said it has been working closely with Manifold on it, and it described Terra Powered by Manifold as the next generation of the Terra.bio platform. Anthropic's model comes in through the upgrades, which include AI agents built on Claude. In its testimonial on Anthropic's Claude for Life Science Teams page, the Broad Institute counted these agents among the most exciting upgrades. It said they enable scientists to carry out tasks "at an entirely new scale and efficiency" and to explore scientific domains in previously impossible ways.